Up to four separate math diagrams can come from a description written in everyday words. An educator who wants, for example, a number line explains that visual in plain language inside Claude, and the diagrams are then generated from the description. The Claude marketplace plugin that works this way is Coteach, which serves K-12 math educators.